A query that names an exact function can slip past semantic search, which is strong on meaning and paraphrase but may miss literal keyword matches. The reverse weakness affects the keyword ranker BM25: it picks out specific terms and phrases without grasping what they mean. Running both and merging their results reduces retrieval failures beyond what context-enriched embeddings achieve by themselves. The Claude Cookbook's contextual retrieval guide, published September 13, 2024, calls this hybrid approach Contextual BM25.